A grant-writing tool for nonprofits has an "archive funder" action. It tries to remove that funder's folder of style instructions for Claude, and if the call is refused, the tool concludes that drafts still depend on the folder and leaves it alone.

Those folders are custom Agent Skills, and the refusal belongs to the Skills API's `skills-2025-10-02` beta, which returns a 400 error when a Skill still has any version. Once the `anthropic-beta: skills-2025-10-02` header is removed, `DELETE /v1/skills/{skill_id}` succeeds and deletes the Skill together with every one of its versions. Nothing refuses on the tool's behalf anymore.

Before dropping the header, the developer should find every delete call and put the tool's own check ahead of it, such as a lookup in the tool's database for drafts that reference the Skill. Migration is optional, so the header can stay until that check ships.